**Q: My gateway logged a rejected subject whose signature verified fine. Can I paste it straight into the allow list for Claude Tag?**

Check one thing first. Before you add an agent's full subject to a Claude Tag federated agent access rule, confirm that it begins with your **Subject prefix**, which contains your organization ID:

```
wimse://identity.anthropic.com/org/<your organization ID>/agent/
```

Don't add a subject that fails this test. Run the same test on the subjects your rule already lists, and remove any that fail. The check applies wherever you pin full subjects, whether that's a gateway mapping, an AWS trust policy condition, a Google Cloud IAM binding, or a VPC Service Controls rule.